**Exit status 1 with instructions to open or stop a session**

If Claude Code exits with status 1, sends no prompt, and explains how to open or stop a running background session, check the command line. Pipes or redirects cause this, as do session-configuring flags (`--model`, `--settings`, `--permission-mode`), output-reading flags (`--json-schema`, `--output-format json`), and flags that limit or rewind the run (`--max-budget-usd`, `--max-turns`). Those flags are examples of each group. Having agent view turned off causes it too. This is how `claude --resume` declines a live background session:

```bash
claude --resume <session> --output-format json
```